# Decision guide: acting on an MCP server's status in Claude Code

Running `claude mcp list` in a terminal shows every Model Context Protocol (MCP) server configured in Claude Code along with its status. The status tells you what stands between Claude Code and the server's tools, and who can deal with it.

**Nothing to do.** `✔ Connected` marks a server that is ready to use.

**You supply a credential.** With `! Needs authentication`, the server is reachable but is waiting on a browser sign-in or on a token passed with `--header`.

**You give approval.** ``⏸ Pending approval (run `claude` here and approve when asked)`` appears for a project-scoped server you haven't approved yet. Run `claude` in that project and approve the server when asked.

**You switch it back on.** `⊘ Disabled for this project (re-enable via /mcp)` means the project's `disabledMcpServers` list turns the server off for this project. If you want it again, re-enable it through `/mcp` inside a session.

**You ask an administrator.** `✘ Blocked by enterprise managed policy` means a policy set by your organization blocks the server, and Claude Code won't connect to it. Your administrator can tell you which policy is responsible.

**You investigate the connection.** Two statuses report connection trouble. `✘ Failed to connect` indicates that no response came from the server, while `✘ Connection error` indicates that the attempt threw an error.

Three of these statuses start with `✘`, so read the text after the symbol. A policy block calls for a conversation with your administrator, and the other two call for troubleshooting the connection.